**New to this: what do I get from `claude --worktree` with no configuration?**

I've just learned that a git worktree is a separate working directory with its own files and branch. If I change no settings in Claude Code, where does it go and what's in it?

Three defaults apply. Claude Code places the worktree under `.claude/worktrees/`, it branches from your repository's default branch, and it checks out tracked files only. So this command:

```bash
claude --worktree feature-auth
```

creates `.claude/worktrees/feature-auth/` at your repository root, on a new branch called `worktree-feature-auth`, without untracked files such as `.env`.

Each default can be changed. The `worktree.baseRef` setting controls the starting point, a `.worktreeinclude` file copies gitignored files in, and a `WorktreeCreate` hook can put worktrees in another location.